Any Claude user can work with agentic capabilities through the chat interface, since Anthropic makes its product for this purpose, Claude Cowork, available to everyone who uses Claude. Newcomers looking for a way to begin can take the getting-started course that Anthropic provides, which is named "Introduction to Claude Cowork."